Less context switching is one benefit claimed in a Claude marketplace listing: project context is kept together, and a user starts actions straight from an IDE or LLM. The plugin making that claim is BrowserStack, which links the BrowserStack Test Platform to IDEs, LLMs or agentic workflows under the heading "Test from any AI tool."